**I just installed the Claude app on the Free plan, and a friend told me Cowork and Claude Code come with it too. Is she right?**

She is mistaken about those two. On the Free plan you get Chat, which is available on all Claude plans. Claude Code and Claude Cowork are available on five plans: Pro, Max, Ultra, Team, and Enterprise. Free is the only one of the six plan types left off that list. The Claude apps themselves are open to all six plans, which may be where the confusion came from, but some features inside the apps are limited to paid plans. To use Claude Code or Cowork, you would need one of those five.